**Half our jobs still run on Claude Fable 5 and half on Claude Fable 5.1. If I move the second half to the new model, which limit do those requests count against?**

They count against a different one. Claude Fable 5.1 and Claude Fable 5 have one rate limit in common, and Claude Fable 5.2 is outside it, with a rate limit of its own. Requests move to that separate limit once you change the model name:

```python
model = "claude-fable-5-1"  # Before
model = "claude-fable-5-2"  # After
```

The headroom you measured on the shared limit doesn't tell you what Claude Fable 5.2 allows. Check your rate limits before production traffic goes over, and compare the Claude Fable 5.2 limit with the load that you plan to send.